**`cost_type` and `token_type` in a daily Python cost breakdown**

`cost_type` and `token_type` are grouping dimensions on the cost endpoint of the beta Usage and Cost Analytics API. Added to workspace, model, service tier, context window and inference geo with `1d` buckets, they split each day's cost finely:

```python
import anthropic

client = anthropic.Anthropic()

rows = client.beta.organization.analytics.cost.list(
    starting_at="2026-09-01T00:00:00Z",
    ending_at="2026-09-08T00:00:00Z",
    time_bucket_width="1d",
    group_by=[
        "workspace_id",
        "model",
        "service_tier",
        "context_window",
        "inference_geo",
        "cost_type",
        "token_type",
    ],
    limit=1000,
)

for row in rows:
    print(row.starting_at, row.group.cost_type, row.group.token_type, row.cost.amount)
```

The day is in `row.starting_at`, each dimension is under `row.group`, and the amount is `row.cost.amount`.